**Why a Claude Code command hook that prints an allow can still block**

A command hook in Claude Code may print `permissionDecision: "allow"`, exit with code 1, and see the action blocked anyway. Exit codes besides 0 and 2 mark the hook as failed regardless of the JSON it wrote, so the script has to finish with exit 0 to return a JSON decision. A hook that never starts, because the executable or script is not there, is treated as failed too. Both cases trigger the block when the hook carries `"onFailure": "block"`, which needs Claude Code v2.1.295 or later.